**Returning thinking blocks to Claude Haiku 4.5**

Thinking blocks hold Claude's reasoning, and an application can pass them back to Claude Haiku 4.5 in the message history without pruning them. The model decides which ones stay. After a user message that isn't a tool result, the Claude API treats the request as though the earlier blocks had never been included: they use no context window and aren't billed. Claude Sonnet 4.5, Claude Opus 4.1, Claude Opus 4 and Claude Sonnet 4 handle returned blocks the same way by default, on platforms that still serve them.